Kenji, a rates strategist, believes the shape of the curve will change but has no view on whether rates overall will rise or fall. He needs a picture of swap rates next to government and inflation data, and trade ideas that fit that view.

The LSEG plugin for Claude lists a workflow for this, Swap Curve Strategy, under Fixed Income & Rates. According to the listing, it builds a full swap curve with government and inflation overlays. It computes curve metrics like 2s10s slope, the gap between the two-year and ten-year points, and butterflies. It also gives DV01-neutral trade recommendations, in which the legs' sensitivities to a one-basis-point rate move offset each other. Strategists such as Kenji are among the plugin's intended users, provided they have active LSEG data entitlements.